**Matching a need to a Claude Code workflow**

If a job will take more than one sitting, resume the earlier Claude Code conversation. When two sessions would edit at the same time, run them in parallel with worktrees so their changes don't collide. To check the approach before any work begins, plan before editing. Research that would clutter your main context can be delegated to subagents, and CI or batch jobs call for piping Claude into scripts. Routine exploring, debugging, refactoring, testing, pull requests and documentation are handled by prompt recipes. Together these six techniques make up Claude Code's common workflows.